Tomás, a graduate student in chemistry, wrote a small program that looks up compounds in his lab's data files. He wants an AI application on his laptop to use it. His current plan has him opening a second terminal and starting a little web server by hand before each session.

The stdio transport of the Model Context Protocol (MCP) fits this setup. In revision 2026-07-28, stdio is one of two standard transports, the bindings that frame and deliver MCP messages. The MCP client launches the server as a subprocess, and messages travel over that subprocess's standard streams. The messages are newline-delimited, which means a newline separates one from the next.

Tomás turns his program into an MCP server that exchanges newline-delimited, UTF-8 encoded JSON-RPC messages on its standard streams. The client then starts it as a subprocess, and no web server is involved.